`/v1/skills` is the path at which the Skills API is served on the Claude API. Developers use this path when working with skills through the API. Anthropic also documents migration steps from `skills-2025-10-02`, which apply to integrations that were built with that identifier and are being brought up to date.